**The `message-threads-2026-08-12` header**

`message-threads-2026-08-12` is the beta header required for message threads on Claude Platform. A message thread holds a conversation on the server briefly, so that later Messages API turns carry only the new messages and the previous response `id`. The header accompanies the `thread` parameter on requests to `/v1/messages`. A first request, for example, sends the header and adds this to its body:

```json
"thread": {"type": "create"}
```